**Is there any real downside to a single blocking `client.messages.create()` call for a book-chapter-length answer? Python SDK, no streaming, big `max_tokens`.**

Yes, and it comes from the network path. A non-streaming request to the Claude API returns its response only at the end, so during a long generation the connection can sit idle. Some networks might drop connections that stay idle for a certain period. If that happens, the request can fail or time out without your code ever receiving a response from Anthropic.

With the Anthropic Python SDK, avoid pairing a large `max_tokens` value with a non-streaming request. For longer-running work such as a full chapter, consider the streaming Messages API, which you reach by passing `stream=True` or by using a `with client.messages.stream(...) as stream` block.